**Budgeting for completeness**

Before a pricing review, the product owner of a patent-research tool asks what it would cost to copy one team's full-detail instruction into the shared system prompt. That instruction tells Claude Opus 5.6 to set no word, page or item target, to never leave points out, and to let the body run as long as the material needs.

Anthropic's testing gives the trade. The text made legal work more complete, and it also made responses to legal and research tasks 25–35 percent longer and 15–25 percent more expensive. Since Claude Opus 5.6 is too terse only in rare cases, the instruction should not be added by default. The team can keep it on the detailed claim reviews where omissions were actually observed and leave quick search answers without it.